A warehouse-planning agent used a shell command to alter its local copy of a supplier reference list. Ten minutes later it is still reading the altered list, and the developer expected the background refresh to have restored the original.

In Claude Managed Agents (beta) self-hosted sandboxes, a sync doesn't automatically undo local edits to a memory store attached with `access: "read_only"`. A memory store is a set of memories that your worker process downloads as files. A file changed locally, for example through `bash`, stays changed until one of two things happens. Either that memory gets a new version in the store, and the worker's next sync overwrites the file with that version, or the worker finishes with the session and removes the directory. Until then the agent keeps seeing its edited list, while the store itself never receives the change.